Extended thinking is a deprecated Claude Platform setting meant for earlier models. A request turns it on with thinking type `"enabled"` and fixes the size of the thinking budget with `budget_tokens`. It serves models where adaptive thinking isn't available, such as Claude Opus 4.5 and Claude Haiku 4.5. The migration path for requests that set `budget_tokens` leads to adaptive thinking and effort. Thinking blocks, their display, streaming, and billing all follow the rules that apply to adaptive thinking.